**The New Look in Claude: Scope and Availability**

Claude on the web and Claude Desktop offer a layout called the new look. It rearranges where things sit on screen and leaves the contents of an account alone: chats, projects, artifacts, plan, and models all stay the same. What a user relearns is navigation. Plugins, connectors, and skills, for example, are gathered under a sidebar entry named Explore, together with other features on the user's plan. On paid plans, scheduled tasks are found at Explore > Scheduled.

The new look is a beta, and it is rolling out gradually. Access depends on both the plan and the software in use. Free, Pro, Max, and Ultra plans are included, while Team and Enterprise plans are not. The supported software is:

- recent versions of Chrome, Edge, and Firefox
- Safari 26 or later on Mac
- Claude for Mac
- Claude for Windows and Claude Desktop for Linux (version 6.0 or later)

Phone browsers, iPad browsers, and Claude for Android do not offer it.

The account menu, which opens from the initials or name in the lower left corner, tells a user where they stand. An entry reading "Back to the old look" means that the new look is already active. An entry reading "Try the new look" turns it on when selected. If the menu does not show "Try the new look," there is nothing to turn on.